`limit` and `page` are the pagination parameters of `GET /v1/environments`, the list operation for environments in Claude Managed Agents (beta). Environments are reusable configuration templates for the containers that sessions use, and the list returns them in pages. A caller that wants every environment has to account for pagination, since a single response may not hold them all.